Reviewing a colleague's agent, a senior engineer wants a few quick checks he can apply without redesigning everything. Anthropic's StockPilot workshop (Code with Claude 2026) offers three, which it calls smell tests. First he looks at how much each tool returns: if a tool hands back more than 2k tokens, the workshop says to use code execution instead. Next he scans the prompt for wording like "always do X before Y". That text belongs in a skill, meaning instructions the agent reads on demand. Last he checks what each subagent produces. A subagent is a separate agent with its own context window and goal, the most costly option in the workshop's framework, and if its output is one number, the workshop says it shouldn't be a subagent.